A supervisory analyst reads a draft that rates a stock a buy while setting the target barely above where it trades today. The rating and the number seem to disagree.

The implied returns check in Task 3 (Valuation Analysis) of the initiating-coverage skill, from Anthropic's anthropics/financial-services repository, covers this case. It asks what IRR (internal rate of return) results from moving from the current price to the price target over 12 months. It then asks whether that return is consistent with the recommendation rating. The workflow's example pairs a current price of $42.00 and a 12-month target of $59.00, an upside of +40.5%, with a BUY / OUTPERFORM rating. The repository states that its agents draft work for review by a qualified professional, so sign-off on the rating remains with a person.